**The `slab/` prefix as evidence of an attach**

`slab/` is a prefix in your Amazon S3 bucket where Anthropic writes Sealed Safety Data for Enterprise Frontier Safeguards (beta). New objects under it, or under `safeguards-data/slab/`, confirm that attaching the bucket to a workspace has taken effect. The bucket's `active` status doesn't confirm it, and neither does reading the workspace back. The evidence fails when another workspace already sends data to the same bucket, since new objects don't show that this attach is working. In that situation, ask your Anthropic account team before you send real traffic.